**Keeping a site's future content out of Anthropic's training data**

Site owners who want their upcoming pages left out of the datasets Anthropic uses to train AI models need to restrict the robot that gathers potential training material. That robot is ClaudeBot, whose collection of web content is meant to help make Anthropic's generative models more useful and safer. Anthropic's other two robots, Claude-User and Claude-SearchBot, handle user-initiated retrieval and search quality, so the training opt-out is expressed by restricting ClaudeBot.